A professional football club's analytics department wants one searchable library of everything its analysts worked through with Claude. The developer drafts a single fetcher and then notices that some work happens on laptops and some happens in the cloud.

The Compliance API divides session transcripts along that line, so the library needs two fetchers. Local session endpoints return transcripts of sessions on users' machines, captured while users are signed in with their Claude Enterprise account. Remote session endpoints return transcripts of sessions that run in the cloud in Anthropic-managed environments. Claude Tag sessions are an exception on location, since they can also run on a self-hosted runner pool, yet they remain remote sessions.

Both families are content endpoints: they serve Claude Enterprise data only and require a Compliance Access Key with the relevant scope. The remote family also carries a second request budget beyond the shared 600 requests per minute.